Claude Models on Google Cloud comes in a Google managed form and an Anthropic managed form, so "install the Google extra" is an ambiguous instruction for the Anthropic Python SDK. A project on the Google managed offering runs `pip install "anthropic[vertex]"`. A project on the Anthropic managed offering runs `pip install "anthropic[google_cloud]"`. In short, the Google managed side uses the extra named `vertex`, while the Anthropic managed side uses the one named `google_cloud`.